**A reminder that should last one turn**

A text adventure game built on Claude needs brief stage directions, such as telling the narrator that the player is in darkness for this move. The developer inserts these notes into the history, where they pile up, consume input tokens and keep sending outdated instructions. His workaround is to delete old notes before every request.

A turn-scoped system message on Claude Platform fits. It is a kind of mid-conversation system message, which is a system instruction added partway through a conversation. The turn-scoped kind applies only until the next user message. After that it stays in the history, but it renders nothing and costs no input tokens.

The game can send the darkness note as a turn-scoped message and leave it in place. Once the player types the next move, the note stops applying.